A `compaction` block carries the summary that threshold compaction writes in the Claude Messages API. This beta feature (header `compact-2026-01-12`, edit `compact_20260112`) summarizes older context whenever input tokens reach the trigger, so a long-running conversation can produce several of these blocks. The last one reflects the final state of the prompt: the content that precedes it is replaced by its generated summary.